**We use five cost codes, so my dashboard reserves exactly five rows from the API. Safe?**

Not quite. A Usage and Cost Analytics API response grouped by `tags.claude_apps[cost_code]` has one row for each tag value that has usage or cost, so the count follows activity. It also has one row for usage with no value. Plan to keep that row around, because some cost has no tag value even for a member who tags all their work. Your dashboard should also handle any value that starts with `anthropic:unknown`, which isn't one of the tag's values and shouldn't be treated as a sixth cost code. Reports with chat and session tags are in beta for eligible Claude Enterprise organizations.